**Out of the box, which hosts can an agent reach from a self-hosted Managed Agents sandbox? I expected some allowlist to be on already.**

No allowlist is applied for you. A self-hosted sandbox has no default egress restriction, so commands running in your container can reach whatever your VPC or firewall permits. Restricting that traffic is up to you, and the environment config, which is just `{"type": "self_hosted"}`, has no networking sub-fields.

The `web_search` and `web_fetch` tools are a separate matter, because they run on Anthropic's servers rather than in your container. Two controls govern them: the agent toolset, through `enabled` and `allowed_domains` / `blocked_domains`, and your organization's web settings on the Console's Capabilities page. A locked-down agent needs both the network rules and those tool settings.